`invention-intake`, a skill in Anthropic's ip-legal plugin (repository anthropics/claude-for-legal), produces an invention screen memo and applies a work-product header according to the user's role. The memo is written to the matter folder if a matter is active, and otherwise to the practice outputs folder. The skill closes with a decision tree of five options: prior-art search, inventor follow-up, specialist review, decline with a thank-you, or the trade-secret route. If the user's role is non-lawyer, it also adds a non-lawyer gate.